**A retry proposal with two missing line items**

In a planning document, a platform engineer proposes that the Claude API agent writing infrastructure configuration should try cheaply first and think harder only when a dry-run check rejects its output. The document promises better results and counts only model tokens.

The pattern is sound: run everything at low effort (`output_config.effort`, the thinking and tool-call depth setting on models that expose it) and re-run failures at a higher level. The proposal needs two corrections.

First, the reason to adopt it is the cost saving. Anthropic's coding runs held the higher setting's pass rate or only slightly beat it, so a quality lift should not be the selling point.

Second, the price is incomplete. It must include whatever the checker costs to run, and the doubled wall-clock time for each task that fails its first attempt, since that task runs twice.